Priya manages engineering at a regional lender. Two things slow her team down: system migrations run long, and senior developers lose hours reading through each other's changes by hand. She wonders how larger institutions have handled the same pressures.

Anthropic says that its on-demand webinar "Claude Code in Financial Services: From Analyzing Data to Modernizing Legacy Systems" speaks to both concerns. According to Anthropic, viewers learn proven best practices from major banks and get actionable guidance on two goals: achieving faster migrations and reducing manual code review overhead. Those two goals line up with Priya's problems. The description of the practices as proven is Anthropic's own. To get the guidance, she can watch the webinar, which Anthropic's technical leaders and internal finance team lead.